**Tying Claude Desktop telemetry to the signed-in user**

On third-party (3P) deployments, the 2026-07-21 release of Claude Desktop (v1.24012.0) made it possible to see which user a telemetry record came from: the person's identity traveled to the configured collector in the OpenTelemetry attribute `enduser.id`. A static `enduser.id` already in place was preserved. The identity also appeared in the Code tab, account menu and sidebar, and administrators were able to switch the behavior off. The key shipped as `enduserAttribution`. Its corrected name, from v1.25927.0 (2026-08-04), is `endUserAttribution`, and that version logged a configuration warning for the old form while continuing to accept it.